**Session budget and task budget: enforcement and unit**

"Session budget" and "task budget" name two distinct controls on Claude Platform. The session budget, part of Claude Managed Agents (beta), is a hard cap in US dollars, written in cents, that the platform enforces on a single session. The task budget, part of the Messages API, is denominated in tokens and is advisory: the model uses it to regulate itself within one agentic loop. Enforcement and unit are the two properties that decide which one fits.